Three decisions face any organization building and maintaining a customer experience agent: what knowledge the agent requires, which systems it has to reach, and which parts of its behavior stay flexible and which are deterministic. Cresta wanted more teams to have access to the judgment behind those decisions so that each would not begin from nothing. The result, described by Anthropic on October 5, 2026, is the agent builder Conductor.